# Worked example: narrowing a memory store with `find_one_by`

In the Anthropic Terraform provider (public beta), the `anthropic_beta_bedrock_memory` data source reads a memory, a text document at a path in a memory store. It requires only `memory_store_id`, the `memstore_...` ID of the store. Alongside `betas`, `memory_id` and `view`, its optional arguments include the nested attribute `find_one_by`, whose three fields, `depth`, `path_prefix` and `view`, are themselves optional.

Suppose a store contains `/notes/todo.md` and `/notes-archive/todo.md`, and the configuration is this:

```hcl
data "anthropic_beta_bedrock_memory" "todo" {
  memory_store_id = "memstore_..."
  find_one_by = {
    path_prefix = "/notes/"
    depth       = 1
  }
}
```

**The prefix.** Only memories whose path starts with `path_prefix` are returned. Matching goes by whole path segments, so `/notes/` picks up `/notes/todo.md` and leaves out `/notes-archive/todo.md`. The trailing `/` is mandatory. Without `path_prefix`, the listing covers the entire store. The value shows up in request URLs, so it should contain no secrets or personally identifiable information.

**The depth.** Setting `depth` to `1` limits the listing to the direct children of the prefix, and any memories further down are grouped into `memory_prefix` items. Had the field been left out, its default of `0` would list every memory beneath `/notes/`.

**The view.** The example omits the nested `view`, so the default `basic` applies and each memory's `content` is `null`. The other accepted value, `full`, includes the content and caps a page at 20 items.